**`contact_group:read:admin` and `contact_group:write:admin`**

These two scopes sit in the IM Group category of Zoom's classic OAuth scopes. `contact_group:read:admin` ("View all contact group information") has two APIs: "List contact groups" and "List contact group members". `contact_group:write:admin` ("Manage all contact group information") has six, for creating, getting, updating and deleting a contact group and for adding or removing its members. The Zoom plugin's classic scopes reference in `anthropics/knowledge-work-plugins` places "Get a contact group" under the write scope rather than the read scope.